**New to this: can I load my system prompt into Claude's cache before any user shows up?**

*The first person to chat after a deploy always waits longer than everyone else.*

Yes, and the technique is called pre-warming. Send a Claude API request with `max_tokens: 0` at startup, or on an interval. The API runs prefill, meaning it reads the prompt, and writes the prompt cache at your `cache_control` breakpoint without generating a reply.

The first real request then finds the entry already in place and avoids the cache-miss latency. Put the breakpoint on the last block that real requests share, such as the system prompt. The cache's time to live still applies: re-warm at least every 5 minutes for the default cache if traffic doesn't keep it warm, or use the 1-hour TTL.